Four things are to be extracted from a team's own documents during setup of Anthropic's `ai-governance-legal` plugin: approved and prohibited tool lists, the structure of its impact assessments, the commitments and prohibitions in its policy, and its vendor positions. For the vendor positions, Claude is told to note where they differ from what the team stated. Setup ends with the practice profile written, a summary displayed and a first task offered. These steps come from the `cold-start-interview` skill.